**If I reword the system prompt in the claude-quickstarts Docker sandbox demo and apply again, I end up with a second, separate agent. Correct?**

No. In the Docker self-hosted sandbox demo, editing `agents/sandbox-demo.md` and running `ant apply` a second time publishes a new version of the same agent. This holds for either part of the file. You can change the YAML frontmatter, which is the agent's configuration, or the text below it, which is the system prompt, and the result is the same: the existing agent gets a new version.

```sh
ant apply .
```

The agent's ID and version are what `ant apply` records in `claude-lock.json`.